The `/ai-governance-legal:customize` skill in Anthropic's claude-for-legal repository tells Claude to show the user a map of what can be customized, grouped, with a one-line summary of each current value. The map has eleven groups: company, regulatory footprint, risk posture, people, use case registry, AI system inventory, vendor AI governance, AI policy commitments, impact assessment house style, workflow and integrations. Claude shows it after reading the config and before asking what to change.